**Does a flag come with proof, or am I just supposed to trust it?**

*My assumption was that risk detection in self-hosted Claude Managed Agents only hands you a warning label, and you dig up the rest yourself.*

It gives you more than a label. Expand the finding and you'll see three headed parts. The evidence you're asking about is under **From the transcript**. The behavior itself, meaning the act that was flagged, is described under **What Claude found**. The recommended fix appears under **What to do**. You can therefore compare the description with the transcript evidence before you act on the recommendation.